An operations team chats with an agent that runs long database exports. They want to ask it questions while an export is in progress, and they don't want one action awaiting a manager's sign-off to hold up everything else. Async tools in Claude Managed Agents, Anthropic's hosted agent service, address both wishes.

With async tools on, the agent keeps working and answers messages while its tool calls run. A pending approval holds only its own call, so if a tool under the `always_ask` permission policy is waiting for the manager's review, the agent's other work goes on. Turning async tools on is the general recommendation for a new agent config. The trade-off is that they can add cost, and they can be turned off if the team decides the expense isn't justified.